A release manager receives a privacy drift report with several findings. Two concern features that launch next month, and one concerns a feature that already shipped. She needs to know what is due when.

The Next steps checklist in the sweep report of the policy-monitor skill (privacy-legal plugin, GitHub repository anthropics/claude-for-legal) sets the order. Each REQUIRED update, where the policy misrepresents practice, needs a decision before the associated feature or processing goes live, or immediately if it is already live. ADVISABLE updates, where the policy is silent but not in conflict, are lower urgency but worth addressing at the next policy refresh. The last line gives the next scheduled sweep date.

If all three findings are REQUIRED, the shipped feature goes to the lawyer today and the other two before launch. The skill drafts language; a human approves every change.